# Questions and answers: feedback and Claude Science conversations

These answers cover the Claude Science desktop app, whose access ended on December 16, 2026 (January 8, 2027 for Enterprise). Claude Science is now in Claude.

**Is safety feedback sent automatically when a chat is paused?**
No. A **Chat paused** card appears when Claude's safeguards pause a chat, and safety feedback goes out only if the member sends it from that card.

**What does the submission contain?**
It contains a copy of that conversation and, if the member writes one, a comment. Known credential formats and email addresses are redacted, and the member is reminded before submission. Anthropic receives it for future improvements to its safety systems.

**Can every organization send it?**
Organizations with HIPAA compliance or customer-managed encryption keys can't, because Anthropic doesn't accept safety feedback from them.

**Can an organization switch feedback off?**
On Team and Enterprise plans, an Owner removes researchers' ability to give feedback by turning off **Rate chats**, found under **Organization settings** > **Data and privacy**.

**What happens when I report a problem in Claude Code?**
If you've used Claude Science with a personal account on a Pro, Max, or Ultra plan, either of these commands at the Claude Code prompt submits feedback:

```
/feedback
/bug
```

Your report goes to Anthropic together with the entire current conversation, for future improvements to its products and safety models.

**Which terms apply to me on Pro or Max?**
Your use of Claude Science falls under the Consumer Terms of Service and the Anthropic Privacy Policy, along with the Claude privacy settings you've chosen in the Settings panel.